**Enabling context editing with the Anthropic Java SDK**

*I want to switch on the context editing beta. My file already imports `com.anthropic.models.messages.MessageCreateParams`, so I just reuse that one, correct?*

Use the beta class of the same name. For this call, both `MessageCreateParams` and the result type `BetaMessage` come from `com.anthropic.models.beta.messages`. Send the request through `client.beta().messages()` and add the header constant `AnthropicBeta.CONTEXT_MANAGEMENT_2025_06_27` with `.addBeta()`:

```java
import com.anthropic.client.AnthropicClient;
import com.anthropic.client.okhttp.AnthropicOkHttpClient;
import com.anthropic.models.beta.AnthropicBeta;
import com.anthropic.models.beta.messages.BetaMessage;
import com.anthropic.models.beta.messages.MessageCreateParams;
import com.anthropic.models.messages.Model;

void main() {
    AnthropicClient client = AnthropicOkHttpClient.fromEnv();

    BetaMessage message = client.beta().messages().create(
        MessageCreateParams.builder()
            .model(Model.CLAUDE_OPUS_5_6)
            .maxTokens(1024L)
            .addBeta(AnthropicBeta.CONTEXT_MANAGEMENT_2025_06_27)
            .addUserMessage("Hello, Claude")
            .build());
}
```

The bare `void main()` is JDK 25 compact style. On earlier JDKs, back to Java 8, put the body in `public static void main(String[] args)` inside a class.